**Troubleshooting: adding or attaching a CMEK key on Claude Platform on AWS**

These entries cover problems when connecting an AWS KMS key to Claude Platform on AWS as a customer-managed encryption key (CMEK).

**The Encryption keys section is missing.** On the Data retention page of the Claude Console, select **Organization** from the top dropdown menu. From there, **Add key** asks for a **Display name** and a **KMS key ARN**.

**The key isn't in the list.** Click **Enter ARN manually**, paste the ARN, and click **Add**.

**The ARN is rejected.** Anthropic accepts neither alias ARNs nor multi-Region keys. Check that you pasted the key's own ARN and that the key is a single-Region key.

**A KMS access error appears on attach.** Attaching tests the key with one encrypt call and one decrypt call, so this is the moment when a faulty key policy surfaces. If your policy lists workspaces, confirm that this workspace is in every list the policy has. Its compartment ID goes in the `StringEquals` entry, and its workspace ARN goes in each `aws:SourceArn` array. Edit the policy, then attach the key.

**You have no compartment ID to put in the policy.** A workspace receives its compartment ID and ARN when it is created. Create the workspace without the key first.

**You want to see the key in use.** After the key takes effect, the calls to it are recorded in CloudTrail.